**An event moved, and no approval request appeared**

Henrik, a product designer, asked Claude to reschedule a critique session, and the event moved right away. That surprised him, because the Google Calendar connector's tools that make changes were still set to **Needs approval**.

His conversation was in the **Auto** permission mode, and new conversations can start in **Auto**. In that mode, Claude can use a **Needs approval** tool without asking unless an automated check flags the action as risky. The check can miss risky actions, so it isn't a substitute for reviewing changes. Selecting **Skip all approvals** in Cowork removes that check too.

To approve each Google Calendar change himself, Henrik selects **Manual** (it can also read **Manually approve**) under **Permission mode** in the message box before he asks for a change.